`lib/claude-code-stack.ts` is the file to edit when changing or adding resources in the CDK stack of anthropics/riv2025-long-horizon-coding-agent-demo, an archived demo repository. After an edit, `cdk diff` previews the changes and `cdk deploy` applies them. The infrastructure README's example adds an SNS topic for alerts and updates the memory alarm to use it.

```typescript
const alertTopic = new sns.Topic(this, 'AlertTopic', {
  topicName: `${projectName}-${environment}-alerts`,
});

memoryAlarm.addAlarmAction(new cdk.aws_cloudwatch_actions.SnsAction(alertTopic));
```